**If the agent needs a CSV as input and the environment is `self_hosted`, can I pass it as a `file` resource on the session?**

That request will be rejected. A self-hosted environment in Claude Managed Agents (beta) accepts one resource type, `memory_store`. A session that includes a `file` resource gets a 400 error from the API, and the same happens with a `github_repository` resource. Scheduled deployments that target a self-hosted environment are held to the identical rule, so they offer no alternative route.

For your CSV, leave the `file` resource out and stage the file for the session instead. Staging files is how a session on a self-hosted environment receives input files of its own.